**What goes after the arrow?**

Diego builds software for an outdoor events company. His Model Context Protocol (MCP) tool assembles its own result, with nicely formatted text plus JSON data. He is stuck on the function signature: he wants to name the result object he builds, and he also wants clients to know the shape of the JSON inside it.

The Python MCP SDK (2.4.0 or higher, Python 3.11 or higher) accepts both through `Annotated`. The first item, `CallToolResult`, tells the SDK that the tool builds its own result. The second item is the Pydantic model that describes the structured content. The MCP weather server tutorial annotates `get_alerts` with `Annotated[CallToolResult, Alerts]` and `get_forecast` with `Annotated[CallToolResult, Forecast]`, and these models become the tools' output schemas.

```python
from typing import Annotated

from mcp.server import MCPServer
from mcp.types import CallToolResult
from pydantic import BaseModel, Field

mcp = MCPServer("weather", version="1.0.0", subscriptions=False)

class Alert(BaseModel):
    event: str = Field(description="The kind of weather event")

class Alerts(BaseModel):
    alerts: list[Alert] = Field(description="Active alerts, empty if there are none")

@mcp.tool(title="Get Weather Alerts")
async def get_alerts(state: str) -> Annotated[CallToolResult, Alerts]:
    """Get weather alerts for a US state."""
    ...
```